`API Error: Server is temporarily limiting requests (not your usage limit)` is the Claude Code message for a short-lived throttle applied by the API. It has nothing to do with your plan quota. Claude Code tells the two apart by checking for the unified quota headers: a real limit response carries them and this throttle response does not. Wait briefly and try again, and check status.claude.com if the error persists.